**`slack_default` versus `default` in Claude Tag**

`slack_default` and `default` are different source types in a channel's `sources` object. The first means that the value comes from the organization's Slack defaults, set in claude.ai. The second means the built-in value, used because no level sets one. The other two types are `slack_channel`, carrying a `slack_channel_id`, for the channel's own value, and `slack_workspace`, carrying a `slack_workspace_id`, for a workspace value. All four come from the Claude Tag API, in beta for Claude Enterprise organizations only.